**Fields on a `claude_projects` remote session**

`claude_projects` is the `product_surface` that the Claude Compliance API (Claude Enterprise) gives remote sessions from the new projects experience, where the project's conversation and each thread run as one or more such sessions. On them, `claude_project_id` is the project's ID, `user` is the project's owner, and `agent_id` is `null`. A thread running on a user's machine can also come back as a local session, with no field connecting the two records.

```json
"agent_id": null,
"product_surface": "claude_projects",
"claude_project_id": "chan_01Hq7ZkXw3Tn5vB8mRc2LdPy"
```